A podcast network's developer shares a transcript-cleanup workflow with teammates who use Claude Code. Its setup step installs a text-processing package for the whole machine. Soon a colleague reports that an unrelated project on her laptop stopped working after the workflow ran.

The workflow is an Agent Skill, a package of instructions and optional scripts that Claude uses when a task matches. In Claude Code, global package installation by Skills is discouraged. Skills should install packages only locally, so that they avoid interfering with the user's computer. The developer should change the setup step and the instructions in `SKILL.md`, the Skill's required file, so that dependencies are installed locally. The Claude API has a stricter rule: a Skill there cannot install new packages during execution at all.